**From attribution result to working list in Common Room's roi-attribution skill**

Common Room's partner-built plugin, kept in Anthropic's knowledge-work-plugins repository on GitHub, includes a skill named roi-attribution. The skill ties sales reps' activity in Common Room to Salesforce outcomes such as opportunities, pipeline and closed-won deals. Most of its steps produce numbers and labels. Its last step, Step 6, produces something a team can act on: it instructs Claude to offer to save the result as a segment, meaning a named list of organizations held in Common Room.

The offer is conditional. Claude is told to make it when the attribution produced a list worth acting on, and the skill illustrates this with two cases that point in opposite directions.

The first case is a list of successes, worded as "accounts that opened opps after the Job Change play". A play is a segment that reps work from, and "opps" is short for opportunities. These accounts serve as a lookalike seed for prospecting, a starting set for finding similar companies.

The second case is a list of non-conversions: "accounts the team sequenced that never opened one". Reps added these accounts to an outreach sequence, but no opportunity followed, so the saved segment works as a re-engagement list.

In either case the user decides whether the segment is made. The skill tells Claude to ask before creating anything and to show two things in that request, the proposed segment name and the count. Claude also looks for a segment that already carries the same name, using the `commonroom_list_objects` tool.